**Our token endpoint takes JWT bearer assertions from several partners. How do I recognize the ones from Claude Managed Agents?**

Look at the `typ` header and the `platform` claim. A workload authorization grant (beta, available by request) has `typ` set to `oauth-wag+jwt`, and Anthropic sets its `platform` claim to `managed_agents`. An example decoded header:

```json
{
  "alg": "ES256",
  "typ": "oauth-wag+jwt",
  "kid": "key-..."
}
```

The `kid` identifies the issuer's key, and `alg` must equal that key's `alg`, currently `ES256`. Never accept `none` or an HMAC algorithm. Recognizing the format is only part of verification: `iss` must still exactly match a customer issuer you stored, and the signature must verify. Claude Tag's tokens use a different format and don't pass these checks.